**Raising `max_tokens` to 64,000**

`max_tokens` is the output cap on a Claude API request. If attempts finish with `stop_reason: max_tokens`, set it to 64,000. Anthropic tested that value and found that just 7 turns out of about 18,000 ran longer, while cost per solved task did not go up. Those numbers come from internal tests and are directional rather than guaranteed, so confirm the effect on your own workload.